**Typing a prompt command when the server name has special characters**

An MCP server's name may contain a character, such as a period, that is not an ASCII letter, digit, underscore, or hyphen. When you type one of that server's prompts as a command in Claude Code, write `_` in place of each such character, so `team.jira` becomes `team_jira`. Hyphens need no change. The substitution applies when you type the `/mcp__servername__promptname` form:

```text
/mcp__team_jira__create_issue login-bug high
```